Sequential batch execution suits Claude API tools with ordering dependencies: the application takes the `tool_use` blocks (Claude's tool calls) from one response, runs them one at a time, and halts when one fails. This strategy is valid, with one obligation. Each call left unrun still needs its own `tool_result`, matched by `tool_use_id` and flagged as an error:

```json
{
  "type": "tool_result",
  "tool_use_id": "toolu_02",
  "is_error": true,
  "content": "Not executed: the preceding write_file call failed."
}
```